**`issuer_url` and `jwks` for an EKS issuer**

`issuer_url` and `jwks` are the two settings to get right when registering an EKS cluster as a federation issuer for Claude API Workload Identity Federation. The URL must exactly match the `iss` claim of the projected token. `jwks` uses discovery mode, because EKS issuers expose a public JWKS endpoint. Register one issuer for each cluster.

```json
{
  "name": "prod-eks-uswest2",
  "issuer_url": "https://oidc.eks.us-west-2.amazonaws.com/id/6FA42E7BFDE8549CB...",
  "jwks": { "type": "discovery" }
}
```